**Who reviews safety information across a whole development program**

To review safety information for Investigational New Drug (IND) safety reporting, a sponsor chooses a group of individuals whose view spans an entire development program, meaning its trials, its INDs and other sources. The FDA Draft Guidance for Industry "Safety Assessment for IND Safety Reporting" describes this group on page 4, and the group is the safety assessment committee. Anthropic's anthropics/healthcare repository on GitHub carries that passage as a quotation inside the NIH/FDA protocol template for Phase 2 and 3 trials bundled with its clinical-trial-protocol skill.